**Telling two profile-related 400s apart**

Whether a 400 carries an error code helps to locate a profile mistake in the Claude API's linked billing beta. The code `user_profile_required` means that the request set `bill_to: "user_profile"` but sent no profile ID, which only a request made with the customer's access token may do. An `invalid_request_error` without any code has several possible causes. One is that an ID was sent but is malformed or doesn't belong to your organization's user profiles. In both situations, check the `anthropic-user-profile-id` header.